**Why wrap `worker.run()` in a task with signal handlers? For a self-hosted Claude Managed Agents worker in Python, that seemed like boilerplate I could delete.**

Keep it, because it turns a stop signal into a cancellation. An `EnvironmentWorker` whose task is cancelled stops its in-flight work item and uploads changed memory files before exiting; killing the process denies it that chance. With `asyncio`, `contextlib` and `signal` imported and `worker` already built:

```python
task = asyncio.create_task(worker.run())
loop = asyncio.get_running_loop()
for signum in (signal.SIGINT, signal.SIGTERM):
    loop.add_signal_handler(signum, task.cancel)
with contextlib.suppress(asyncio.CancelledError):
    await task
```

Both `SIGINT` and `SIGTERM` are routed to `task.cancel`. Awaiting the task gives the worker time to finish that cleanup, and `contextlib.suppress` absorbs the resulting `asyncio.CancelledError`.